**Someone told me Claude now does 70% of all the work at N26. Is that what was reported?**

No, the claim is narrower. Anthropic's N26 customer story says that one year after implementing Claude, the bank had automated up to 70% of tasks across targeted processes. The figure is an upper bound, and it covers only the processes N26 targeted, not the whole bank. The story adds that ongoing improvements were continuing to push the numbers higher. A second figure carries similar limits: manual processing fell by up to 50% across specific processes.